The `tunnel` block in `values.yaml` for Anthropic's MCP tunnel Helm chart (Claude Platform, research preview, programmatic access) carries two keys:

```yaml
tunnel:
  id: ""
  tokenVersion: "1"
```

An empty `id` tells the setup hook to create a tunnel during install, while a `tnl_...` value attaches the deployment to a tunnel that already exists in the Claude Console. Raising `tokenVersion` causes the tunnel token to be rotated on the next upgrade.